Managing members, invites, workspaces, or API keys through the Claude SDKs no longer requires a beta namespace as of September 30, 2026. The same holds for organization info, rate limits, service accounts, workload identity federation, customer-managed encryption keys, and compliance settings. Scripts written against the beta names still find them in the releases that made the change. These Admin API methods are now called under the non-beta names:

```
SDKs:    client.beta.organization  ->  client.organization
ant CLI: ant beta:organization     ->  ant organization
```